A developer at a small agency has been handed a client project whose interface must be built from Adobe's own set of React components, and she wants Claude to have something specific to that library while she works. The Claude marketplace on claude.com lists a plugin for this purpose, called React Spectrum (S2). Its stated aim is to build apps with Adobe's React Spectrum component library. The listing sits at https://claude.com/marketplace/plugins/react-spectrum-s2, and it carries an "Add to Claude" link that opens in a new tab. Once added, the plugin supplies tools for browsing the React Spectrum (S2) documentation, so the developer's work on the client app can draw on the library's documentation pages, icons, illustrations and styling token values.